google-ads-account-health is the Google Ads audit skill in HireOtto Marketing Skills, a Claude marketplace plugin from HireOtto. Its audit covers eight areas of a Google Ads account: account structure, campaign settings, Quality Score, match types, negative keywords, geography, device performance and Search visibility.